A briefing on next week's meetings leaves behind things to prepare and people responsible for preparing them. In Claude Cowork, keeping track of those prep tasks and their owners is handled by a skill in the Productivity plugin named `/task-management`. The briefs themselves are written by a different skill in that plugin, `/start`, so the two cover the briefing and its follow-up work.